A participant who wants to learn more about what Anthropic does with information from a research interview has a dedicated policy to read. The responses, account data and metadata gathered by the Anthropic Interviewer survey tool are together called Study Participation Data, and the way Anthropic handles them is explained at greater length in the Supplemental Anthropic Interviewer Privacy Policy.